**Got access to the usage and cost reports for our Claude API workload. How should the savings column in my optimization write-up look?**

Give each cost lever a dollar range and label it `measured`. Usage and cost reports are the strongest evidence tier, and the one in which a dollar range is itself the claim. The label lets readers tell these figures apart from estimates, which use different units: a percentage of the bill when you have only app-side `usage` logs or a reported total, and relative buckets after a pure code read. Each range is still a savings ceiling, the most the lever could save. Where two levers claim the same tokens, deflate the lower-ranked one for the overlap so the shortlist cannot sum past the bill.